A product launch has wrapped up, and the launch channel has gone quiet. Each Friday a digest still appears there with little to report. Kenji, a marketing coordinator, has been ignoring it, since he did not set it up and fears that ending it would be hard to undo when the next launch starts.

The digest is a Claude Tag routine, work that Claude repeats on a schedule until someone in the channel changes or pauses it. Anyone in the channel can stop a routine by naming it, so Kenji can write, "@Claude, stop the weekly digest." Bringing it back is light work too: one message sets the routine up again later. When the next launch begins, a teammate sends that message with the day, time zone and sections the team wants.